A QA engineer keeps typing "the tests still fail, keep going" whenever Claude Code wraps up early. A hook, a script that Claude Code runs automatically at a lifecycle event, can do that for her by exiting with code 2 while the tests are red.

The outcome depends on the event:

* `Stop`: prevents Claude from stopping and continues the conversation.
* `SubagentStop`: prevents the subagent from stopping.
* `TeammateIdle`: keeps the teammate working instead of going idle.
* `TaskCompleted`: prevents the task from being marked as completed.
* `TaskCreated`: rolls back the task creation.

She picks `Stop` for the main conversation:

```bash
npm test || { echo "Tests still fail" >&2; exit 2; }
```

The `onFailure` field has no effect on `Stop`, `SubagentStop`, `TaskCompleted`, or `TeammateIdle` hooks, because Claude can't repair a hook that won't run.